**All I got from our Azure customer was a vault URI. Is that sufficient to register their EFS key?**

Ask for two more values. For an Azure Key Vault key held by an Enterprise Frontier Safeguards (EFS) customer on Claude Platform, you need the vault URI, the key name and the tenant ID.

While you're in touch, check their tagging. At the step where the Azure Key Vault customer-managed encryption key (CMEK) guide adds the organization tag, the customer also adds a tag named `anthropic-efs-user-profile`. Its value is their user profile ID with the capitals kept, for example `uprof_011CZkZCu8hGbp5mYRQgUmz9`. Before you register the key, confirm that the tenant is really theirs, because Anthropic doesn't check who owns a key.